A migration review from Opus 4.8 or Opus 4.7 to Claude Opus 5 should include the Go requests that never mention reasoning. Those Claude API calls ran without thinking on the two earlier models, and Claude Opus 5 handles them with adaptive thinking, deciding for itself when to reason and how much. The cause is the changed meaning of an unset `Thinking` field in the Anthropic Go SDK. To keep thinking off on Claude Opus 5, send `OfDisabled` at effort `high` or lower.